**Who planted synthetic attacks in real coding runs to test auto mode**

To find where the classifier behind Claude Code's auto mode fails, Anthropic had synthetic attacks inserted into trajectories taken from real coding work. One dataset addressed broad failures, a second addressed data exfiltration, and a third addressed safety-related threats. Auto mode is the setting in which that classifier, rather than a person clicking through prompts, reviews tool calls. The pilot lasted two weeks, and Anthropic's partner for it was Apollo Research, an AI safety startup based in the UK.